**A teammate's pull request gives our app's service account `roles/claude.admin` "to be safe". The app sends messages and manages files and batches on Claude Models on Google Cloud (Anthropic managed). Overkill?**

Yes, `roles/claude.user` already covers that work. It allows creating and changing workspace resources, which includes sending messages, counting tokens, and managing batches, files, skills and Claude Managed Agents resources. The admin role adds permissions checked on your Anthropic organization. Grant the user role on the project:

```bash
gcloud projects add-iam-policy-binding my-project-id \
  --member="serviceAccount:my-app@my-project-id.iam.gserviceaccount.com" \
  --role="roles/claude.user"
```

Replace `my-project-id` and the service account address with your own values. A new grant can take a moment to apply.